At a school district, each teacher's Documents folder is redirected to a file server, and Windows keeps it available offline through Offline Files. Owen, the IT coordinator, is writing the staff guide for Claude Desktop on third-party (3P) on Windows and plans to suggest Documents as the folder to attach for tasks.

He should say the opposite. For tasks, users should not attach a network folder that Windows keeps available offline through Offline Files, and a redirected Documents folder is a typical example. In that kind of folder, a shell command that the agent runs to rename or save a file can delete the file instead, from both the user's computer and the file server. This can happen even if the user never approved deleting files. The guide should point teachers to a folder on the `C:` drive.